**Is there a way to get Claude Code plugins installed when Claude runs in CI through the base action? Some of ours come from a marketplace hosted in a Git repo.**

The Claude Code Base Action (`anthropics/claude-code-base-action`), which runs Claude Code in GitHub Actions workflows, has two inputs for this. The `plugins` input takes the names of the Claude Code plugins to install. The `plugin_marketplaces` input takes the Git URLs of plugin marketplaces to install.

Both inputs expect newline-separated values, so each plugin name or marketplace URL goes on its own line. For your setup, the marketplace's Git URL goes in `plugin_marketplaces` and the plugin names go in `plugins`. The two inputs are optional, and each defaults to an empty string.